A backend developer named Tomasz is writing a small wrapper library for his colleagues. It has to start a new unit of work on the Claude API, look up earlier ones, change them and clear them away, and he needs the exact routes.

The Sessions endpoints in the Claude API beta cover all of these jobs with six operations:

```
POST   /v1/sessions                        Create Session
GET    /v1/sessions                        List Sessions
GET    /v1/sessions/{session_id}           Get Session
POST   /v1/sessions/{session_id}           Update Session
DELETE /v1/sessions/{session_id}           Delete Session
POST   /v1/sessions/{session_id}/archive   Archive Session
```

The placeholder `{session_id}` stands for the ID of one session. Tomasz notes two details for his wrapper. An update is a `POST` to the session's own path, so the method is the same as for creation and only the path differs. Deleting and archiving are separate operations: deletion uses the `DELETE` method, while archiving is a `POST` to the `/archive` subpath.